Two teams that both work on AWS can need different strings to reach Claude Opus 4.7. On Claude Platform on AWS, the model ID has no prefix and reads `claude-opus-4-7`. That same ID is used on the Claude API, on Microsoft Foundry, and on Claude Models on Google Cloud in both its Google managed and Anthropic managed forms. A team on Amazon Bedrock instead passes `anthropic.claude-opus-4-7`, and a team on Amazon Bedrock (bedrock-runtime) passes `global.anthropic.claude-opus-4-7`.